`extra_field()` and `serde_json::to_value()` cover the two directions of forward compatibility in the Anthropic Rust SDK (beta), meaning the use of Claude API features that the SDK has no types for. The first sends an untyped parameter in the request. The second comes from the `serde_json` crate (`cargo add serde_json`) and turns the response into JSON that you can index by field name.

```rust
let params = params.extra_field("new_parameter", true);
let message = client.messages().create(params).await?;
let fields = serde_json::to_value(&message)?;
println!("{}", fields["new_field"]);
```

If the response has no such field, the lookup gives null.